Self-hosted sandbox users have a worker update to do first, and anyone relying on session webhooks should expect that a call might produce none. Those cautions concern one Claude Managed Agents capability, in beta under the header `managed-agents-2026-04-01`, that supports both features. It also supports OpenTelemetry spans, scheduled deployments, web fetch, MCP servers, defined outcomes, workflow runs, advisors, subagents, session budgets and permission policies. The capability is async tools.